**The 5-minute-to-1-hour switch, priced per model**

The 5-minute-to-1-hour switch is the first 1-hour request that adds a turn to a conversation held in the 5-minute prompt cache; it rewrites the whole prompt. Anthropic priced it from the `usage` fields at list prices, at just over 100,000 tokens with `max_tokens` at 16 (measured October 21, 2026).

| Model | Switching request | Turn that read the cache |
| --- | --- | --- |
| Claude Fable 5.1 | $2.01 USD | $0.026 USD |
| Claude Opus 5.5 | $0.80 USD | $0.020 USD |
| Claude Sonnet 5.5 | $0.40 USD | $0.010 USD |
| Claude Haiku 5.5 (long context prices) | $0.10 USD | $0.005 USD |